**I just added someone to our Okta group, but their Claude access hasn't changed. Do I have to wait for the next sync?**

No. In a Claude Enterprise organization that pulls identity provider groups in through SCIM directory sync, you can force an immediate sync. Open the Groups section of Organization settings and click "SCIM sync" instead of waiting for the next scheduled run. Once the sync happens, a member added to the IdP group picks up the custom role assigned to that group, and a member removed from it loses the permission. The custom role's permissions only apply if the member's role is set to "Custom," so check that as well if their access still looks unchanged.